A veterinary-supply wholesaler's developer has a Python snippet that lists only the tool calls from a reordering agent's session. She now wants to repeat the query from a terminal, and a colleague needs it in a Go service. Copying the parameter name letter for letter won't carry over.

In Claude Managed Agents (beta), listing a session's past events accepts a filter by event type, and each interface spells it its own way:

| Interface | Filter name |
|---|---|
| Python SDK | `types` |
| curl | `types[]` |
| CLI | `--type` |
| C# and Go | `Types` |

Note the square brackets in curl and the singular form in the CLI. Her Python original looks like this:

```python
events = client.beta.sessions.events.list(
    session.id,
    types=["agent.tool_use", "agent.tool_result"],
)
```

Whichever spelling applies, the filter returns only the event types that you name.